**`No such tool available` in Claude Code**

```text
Error: No such tool available: <tool name>
```

This Claude Code error means Claude called a tool by a name that isn't in the session's tool list. A call whose tool name Claude Code cut to 200 characters fails with the same error. Claude Code hands the error back to Claude as the result of the tool call, and the turn continues. When it appears only once, you don't need to do anything, because Claude reads the error and carries on.